**Silent session renewal when Google is the identity provider**

Asking Google for `offline_access` has no effect, since Google ignores the scope. That matters for a Claude apps gateway, whose silent renewal of Claude Code developers' sessions depends on refresh tokens. To get them from Google Workspace, list only three scopes with `oidc.scopes: [openid, profile, email]`, and pass Google's offline access and consent parameters with `oidc.extra_auth_params: { access_type: offline, prompt: consent }`.